A supervising partner reading a drafted demand letter wants to know which legal authorities she can trust and which nobody has checked. The cease-desist skill of the ip-legal plugin, in Anthropic's claude-for-legal repository, makes that visible. A citation stays a placeholder unless the user provided it or a research tool returned it:

```
[CITE: Lanham Act §32, 15 U.S.C. §1114]
```

The skill also tells Claude to tag every citation with its origin and never to strip the tags:

```
[Westlaw]
[user provided]
[model knowledge — verify]
[web search — verify]
```

The legal basis, part 7 of the cease-and-desist letter, draws as applicable on Lanham Act §32, §43(a), 17 U.S.C. §501, state UCL or contract provisions. Tags flagged `verify` get checked first, before the letter is sent.